**Finding out why EFS is unavailable for a workspace**

Before trying to move a Claude Platform workspace to Enterprise Frontier Safeguards (EFS, beta), rule out two cases. If the workspace handles protected health information (PHI), leave it off EFS. If it is the Default Workspace, the option can't be selected at all. For a workspace that the Claude Console flags as unable to use the feature, the explanation and the next action appear in a tooltip. That tooltip belongs to the **Ineligible** badge on the **Enterprise Frontier Safeguards** card.